**Invoking `/litigation-legal:oc-status`**

`/litigation-legal:oc-status` is the command that runs the oc-status skill in the litigation-legal plugin of Anthropic's claude-for-legal repository. It is intended for cases where a user asks for outside counsel (OC) status requests, weekly outside counsel check-ins, or per-matter status emails drafted from the portfolio log, which is the plugin's record of matters. The command does not schedule itself. Automated scheduling depends on a scheduled-tasks integration that is not bundled, so the documented way to run it weekly is to set a recurring reminder to invoke it.